The cluster at a furniture factory hosts a maintenance-log tool that floor supervisors want to query through Claude. Its outbound rules block `api.anthropic.com`, and the developer has no way to get that host opened.

This is one of the cases for using your own certificates with an MCP tunnel in Claude Enterprise. Choose them when you can't give a deployment a setup token or access to `api.anthropic.com`. Under the setup token option, the setup component of the tunnel stack (the deployed tunnel software) creates and adds the certificate authority (CA). With your own certificates, people do that work instead.

The developer creates the CA, and an Owner or Primary Owner adds it in claude.ai. The stack then needs only a connect token among the two token types. She can pick either "your own CA" or "your own server certificate", since both follow this arrangement.